**Q: I work in operations at a health insurer. Does Anthropic pitch Claude for anything on our side of healthcare, or is it only for doctors and clinics?**

Anthropic addresses payers directly. Payers are the organizations, such as insurers, that pay for care. The claude.com contact-sales page for healthcare administration names three ways Claude helps them: modernizing legacy systems, building agents for complex workflows, and reducing cost on G&A (general and administrative) tasks. According to Anthropic, this work is "powered by AI aligned with your organization's values and compliance requirements." These are the company's own claims about Claude. The page asks visitors to describe their needs under the heading "Tell us about your use case."